Engineers designing, product managers prototyping, and designers shipping software are the three role crossings that Anthropic's Figma case study uses to show how teams' approach to product development is changing. The case study treats the change as something deeper than a matter of tools, since the lines between these roles are blurring. It attributes that blurring to Figma Make, the Figma product in which Claude turns a typed prompt or an existing design into a functional, interactive prototype.